**Q: We use only Cowork, no terminal at all. Which Claude Desktop policy key sets how long old tasks stay on a computer?**

None of them does. The setting you want is `cleanupPeriodDays`, and it belongs to Claude Code's managed settings, which are separate from the Claude Desktop policy (the macOS configuration profile or Windows registry values for the app). You deliver it through Claude Code's managed settings even when nobody in your organization opens Claude Code in a terminal.

With the HIPAA configuration applied, an organization setting on Claude Enterprise plans, Claude Desktop deletes inactive Cowork tasks once that many days have passed. This key also behaves differently from other managed settings in Cowork (local mode): Claude Desktop reads it, and the Cowork task itself does not.